A scheduled deployment or client that uses an earlier agent version is easy to miss when dynamic workflows (beta) are being disabled on a self-hosted Claude Managed Agents server. The server then refuses sessions for any agent that still has workflows. So the order matters: owners disable workflows in each affected agent's workflow settings, deployments and clients move to the new version, and the server setting changes last. The affected agents are those with the multiagent type `multiagent_20261001`.